**Q: Just checking: if my Claude Code slash command doesn't name a model, it uses whatever the conversation is on?**

That's right. The frontmatter reference in Anthropic's plugin-dev plugin lists the default for the `model` field as "Inherits from conversation". The field belongs to the YAML frontmatter at the top of the command file, and it specifies which Claude model executes the command. It is an optional string, and the listed values are `sonnet`, `opus` and `haiku`.

To pick a model for one command, add the line:

```yaml
---
description: Format code file
model: haiku
---
```

With `model: haiku` in place, the file specifies `haiku` for that command. Remove the line and the command goes back to inheriting from the conversation.